Replies that arrive whole rather than streaming in the Chat SDK × Claude Managed Agents quickstart are the expected behavior for an organization that lacks a particular gate, and the rest of the app keeps working. The quickstart's README (`managed-agents/chat-sdk` in anthropics/claude-quickstarts) explains that the gating is per organization and applies while the 2026-07-01 Managed Agents update rolls out. The gated feature is token previews, named `event_deltas`.